Every week a lab coordinator drags instrument logs into a conversation with Claude, waits for a summary, saves the result and moves it back to the project directory. Her downloads folder is full of near-duplicate copies, and she sometimes loses track of which one is current.

Claude Cowork ends that round trip. Unlike Claude Chat, Cowork can access local folders: it reads and writes files where they are on her computer, with no upload or download step. She gives Cowork the project folder and describes the summary she wants, and the output is saved next to the inputs, in the same place as the logs. If the job called for changing a file outside that working folder, Claude would ask for her approval first.